Each morning, an operator at a wind-farm maintenance company logs in to every server and counts processes to guess whether the inspection-report agent is falling behind. The agent runs on Claude Managed Agents (beta) in a self-hosted environment, one created with `type: "self_hosted"`, and the platform can answer the question directly. WorkQueueStats reports on that environment's work queue and returns depth, pending and workers information.

```http
GET /v1/environments/{environment_id}/work/stats
x-api-key: <key>
anthropic-version: 2026-10-21
anthropic-beta: managed-agents-2026-04-01
```

The API key travels in the `x-api-key` header for this call. From Python or TypeScript, the matching method is `client.beta.environments.work.stats`, and the SDK adds the beta header itself. One request for the environment gives the operator the backlog and worker picture that the manual count only approximated.